An accounting firm's developer, Hideo, has Claude click "Export" on a bank portal. The button points to one address, which redirects to a file server, and the large statement is still transferring when the click returns. He needs to tell Claude that the file is on its way.

The Claude Messages API covers this with a `download_started` entry in the `state_changes` array of the `browser_state` block, which he returns inside the `tool_result` for the browser toolset member call. The entry reports a file download that started during the call. Hideo assigns the `download_id` himself and keeps it stable across every state change that reports this download. The `url` is the final post-redirect URL that the file was served from, not the button's original address.

```json
{
  "type": "download_started",
  "download_id": "dl-statement-1",
  "url": "https://files.example.com/statements/march.csv"
}
```